**I'm pretty new to all this. My build just failed in the VS Code terminal, and a friend said I can simply ask Claude about it without pasting the error. Is that right, and what do I type?**

Your friend is right. Open the chat panel in the Claude VS Code extension and ask a plain question such as "why did my build fail?" You can skip copying the error into the prompt, because Claude can be asked about recent commands you ran in the integrated terminal and their output. Anthropic announced this in the Claude changelog on December 13, 2026. Some setups don't have the feature, including third-party providers or with telemetry turned off.